**Should the app answer a tool call made before the refusal?**

No. If a model asked for a tool, then refused mid-stream, and server-side fallback (a Claude API beta) handed the turn to another model, the application sends no `tool_result` for that call and strips its `tool_use` block from the returned turn. Server tools are handled by outcome. One that has a result stays in the turn along with that result, while one that has no result is omitted. The dividing line for both rules is the last `fallback` block in `content`.